Translating a complete document without losing its layout is a job that a Claude user can request in chat through a marketplace plugin. Sorting the files of a pdf.net library into folders is handled the same way. Both abilities are claimed in the listing for PDF.net, the plugin that connects a user's pdf.net library to Claude.